Project instructions, which give Claude the context and requirements of one project, are particularly useful in two situations. The first is work on focused tasks. The second is when Claude has to maintain consistent context across multiple conversations that belong to the same project. They apply only to chats within the project where they are set.